**Q: I'm new to managing our Claude organization, and one of our identity provider connections has disappeared. Is there a record of it being removed, and can I tell whether directory sync went with it?**

There is a record. The Claude Compliance API activity feed (`GET /v1/compliance/activities`) has an activity type named `org_idp_connection_deleted`. It means that an identity provider connection was removed from the parent organization, along with the settings that referenced it.

Three fields answer your questions:

- `idp_connection_id` identifies the deleted connection, for example "idpc_01Ab...".
- `display_name` is the name the connection had at the time of deletion.
- `directory_removed` is a boolean that says whether a directory sync connection was removed together with it.

If `directory_removed` is `true`, a directory sync connection was removed too. If it is `false`, none was removed in that deletion.